An accurate output token count in the Claude Agent SDK, in TypeScript or Python, comes from the result message of a `query()` call. The API reports the real output count at the end of a response, and Claude Code adds it there. Assistant messages remain the right place for step-by-step input and cache tokens, provided that repeated message IDs from parallel tool use are counted once. The one per-step field to leave out of any total is `output_tokens`, which holds only a placeholder even after deduplication.